Whether a finished math check is delivered as slides or as files depends on the tools available to Claude. If an artifact tool can build from published types and Slides appears among them, the instructions in `rendering/claude-artifact.md` apply. Otherwise the student check and teacher guide are both written to `$OUTPUT_DIR`. Before making that choice, Claude reads all of `references/output.md`, and the whole thing occurs in the turn in which the check is built in Step 4. This routing is Step 5, Output, of the k12-check-for-understanding skill in Anthropic's k12-teacher-skills repository.